**My meetings get moved around constantly, so half my trips change after I've booked them. If I use Otto Travel in Claude, can I fix a trip just by asking?**

Yes. Otto Travel, a business travel plugin in the Claude marketplace, says in its listing that you handle changed plans by asking in the conversation. It names three kinds of change: rescheduling or rebooking a flight, extending a hotel stay by a night, and cancelling. Two of the listing's sample requests show the style: "Have Otto move my Thursday flight to Friday" and "Otto, extend my Chicago hotel one more night". For cancellations, the plugin's tools include one called `cancel_booking`.